Getting Claude to do work in a small business's own software takes a toggle, a set of connections, and a choice of job. The toggle is found in Claude Cowork; after flipping it, the user links tools like HubSpot or Microsoft 365 and then selects the task. What this toggle turns on is Claude for Small Business, Anthropic's bundle of connectors and ready-made workflows.